Before testing a Zoom Team Chat slash command, a developer should check which Zoom account the test is running in. Slash commands for the Chatbot API are scoped to an account, so the test has to happen in the right one. This caution is one of two pitfalls named in the slash-commands example of the team-chat skill, part of the partner-built Zoom plugin for Claude in the `anthropics/knowledge-work-plugins` repository.